Priya, a research operations lead, has already built a fact-checking agent. She wants a second agent's runs to be able to use it at one exact revision.

In the Anthropic Terraform provider, which is in public beta, `anthropic_beta_agent` defines a Claude Managed Agents agent. Its list `multiagent.multiagent_20261001.workflows.enabled.predefined_agents` names the predefined agents that a run's plan can use. An entry can hold an `agent` block with two optional attributes. `id` is a String holding the agent ID, and `version` is a Number that selects the specific agent version. If `version` is given, it must be at least 1. Priya sets both:

```terraform
resource "anthropic_beta_agent" "checker" {
  model = { id = "claude-opus-5-5" }
  name  = "Fact Checker"
}

resource "anthropic_beta_agent" "lead" {
  model = { id = "claude-opus-5-5" }
  name  = "Research Lead"
  multiagent = { multiagent_20261001 = { workflows = { enabled = {
    predefined_agents = [{
      agent = { id = anthropic_beta_agent.checker.id, version = 2 }
    }]
  } } } }
}
```